# One contract, two consumers: Canopy's backend and frontend compared

In the Canopy build plan, a specification for a JIRA-like app stored at prompts/canopy/BUILD_PLAN.md in Anthropic's archived repository anthropics/riv2025-long-horizon-coding-agent-demo, both halves of the app depend on one package, `@canopy/shared`. Phase 1 produces it before any other code. It contains Zod schemas for common, project, issue, sprint, board, comment and search in shared/src/schemas/, `z.infer<>` types in shared/src/types.ts, and the route map in shared/src/endpoints.ts, all re-exported from shared/src/index.ts. The plan says that this contract is written first and must never drift.

| | Backend | Frontend |
|---|---|---|
| Phase | 2b | 3 |
| First step | Lambda handler router (index.ts) | Typed fetch wrapper |
| Next layer | DynamoDB client helpers (db.ts) | React Query hooks: `useProjects`, `useIssues`, `useSprints` |
| Use of the contract | Imports schemas for validation | Typed against shared/endpoints.ts |
| Rule | No duplicate types | No freestyle types |

On the backend, the contract checks data. Project handlers import `CreateProjectSchema` from `@canopy/shared` and validate with `.parse()`. Issue handlers cover CRUD and bulk update, all validated through shared schemas. Sprint handlers create, start and complete sprints with a state machine, and handlers for boards, comments and search round out the phase.

On the frontend, the contract shapes the API client. The fetch wrapper uses the endpoints from `@canopy/shared`, and the hooks wrap that client. Visible features come afterward: routing, layout, project and issue CRUD, drag-and-drop on board and backlog, sprint planning, epics, search with MiniSearch, a JQL-like filter parser, burndown and velocity charts, and a dashboard. Phase 3 commits after each major feature group.